Agents whose risk sits in MCP servers or web tools gain little from sandbox network policy, as those never pass through a sandbox. A team with sandboxes on more than one host, or one served by a single static `policy.yaml` as in `../openshell`, should also look elsewhere. The intended case is different: multiple kinds of agents on self-hosted sandboxes, limits set by one person and operated by another, and a need to demonstrate later that they held. Anthropic's `openshell-policy` quickstart for NVIDIA OpenShell is built for that case.